**Checklist: attaching a tunneled MCP server before a demo**

Use this list when a Claude Managed Agents session in the Claude Console has to reach an MCP server through an MCP tunnel (research preview on Claude Platform). It assumes that the tunnel stack is already running in your network.

- [ ] On `platform.claude.com/sessions`, the workspace picker shows the workspace that holds the tunnel, and **Create session** is open.
- [ ] **Create new agent** is selected in the **Agent** dropdown menu and **Name** is filled in. The dialog box can add MCP servers only to a new agent.
- [ ] Under **MCP servers**, the card's **Select a server** menu lists the tunnel at the top. If it is absent, the tunnel is in another workspace or has no active CA certificate.
- [ ] **Subdomain** matches an entry in the proxy's `routes` map, and **Path** is the path the server expects. With `wiki` and `mcp`, **Resolves to** reads `https://wiki.abcd1234.tunnel.anthropic.com/mcp`.
- [ ] The **Environment** field has a selection. Without a warning below it, nothing needs to change. If it warns that MCP servers are blocked, click **Edit environment** (a new browser tab opens), add `wiki.abcd1234.tunnel.anthropic.com` to **Allowed hosts** under **Networking**, keep **Allow MCP servers** unchecked, and click **Save**.
- [ ] **Credential vaults** holds only the vaults this session needs, and the authorization checkbox is selected if any vault remains.
- [ ] **Create session** has been clicked, which saves the agent and opens the session.
- [ ] A request to use one of the server's tools produced a tool call and then its result.